**Reading a thread's tool configuration**

*Where in the thread listing for Claude Managed Agents do the tool settings show up? I want to check the permission policy.*

Look in the `tools` array of each thread's `agent` object. In the example response for List Session Threads (`GET /v1/sessions/{session_id}/threads`, a beta endpoint of the Claude API), that array holds one entry:

```json
"tools": [
  {
    "configs": [],
    "default_config": {
      "enabled": true,
      "permission_policy": {
        "type": "always_ask"
      }
    },
    "type": "agent_toolset_20260401"
  }
]
```

The entry's `type` is `agent_toolset_20260401`. It has a `configs` array, empty in this example, and a `default_config` object in which `enabled` is `true` and `permission_policy` has the type `always_ask`. The value you want is at `default_config.permission_policy.type` within the entry.